An application stack that includes Claude has a model, the app itself and its users, and each one is served by a different Model Context Protocol (MCP) server primitive. The model is served by tools. For the app, the matching primitive is resources. Users get theirs in the form of prompts. Asking who a feature is for points to the primitive to build.